Step 4 of the estate-and-tax-brief skill, in Anthropic's Claude for Financial Advisors plugin, is a defined route and not a question put to the advisor. It reads every custodian, portfolio and alts platform for which Claude found tools and cross-checks their account titling. When two of those platforms contradict each other, that disagreement is Step 4's blocking conflict. The skill's other reads differ: where more than one system could serve them, the advisor is asked which one is the book of record.